**Who pays when a chat user drives Managed Agents through MCP**

Non-technical users can chat with Claude Managed Agents without API keys of their own when a server holds the Anthropic credentials for them. The consequence is that the charges land on those server credentials, and the chat user's account is not billed. Two controls limit the spend: workspace limits sized with this arrangement in mind, and a session budget set at the agent level. This billing model is intentional in `managed-agents/mcp-server-typescript`, the MCP server quickstart in anthropics/claude-quickstarts that wraps the Managed Agents Sessions API.